The `/new-sdk-app` command, part of the Agent SDK Development Plugin in anthropics/claude-plugins-official, sets standards for the code Claude writes when creating a Claude Agent SDK application. It tells Claude to ensure that all code examples are functional and include proper error handling. It also tells Claude to use modern syntax and patterns that are compatible with the latest version of the SDK.